Claude moves through an Agent Skill's directory as a filesystem, opening bundled files through bash when a task needs them. Paths should therefore be written with forward slashes: `reference/finance.md` is the right form, and a Windows-style version with a backslash is not. Depth matters too, so the links to supporting files shouldn't be nested in chains. The pre-sharing checks that capture this are "file references are one level deep" and "no Windows-style paths."